**Questions and answers on the Claude Compliance API integrations**

*Who are the integrations meant for?*
They are aimed at IT and security teams. According to the Claude changelog, the integrations let those teams govern Claude the way they govern the rest of their stack.

*Which account types does the changelog list?*
It lists two, Enterprise and API.

*How many integrations were announced, and were all of them ready?*
Anthropic introduced 28. Some were still in preview or marked as coming soon at the time of the announcement.

*What do they connect Claude to?*
They link Claude to security and compliance tools that an organization's team already runs.

*What conversation content can be reached through the Claude Compliance API?*
The Compliance API, which the integrations are built on, gives programmatic access to chats, uploaded files and projects. Anthropic identifies Claude Enterprise as the origin of this conversation content.

*What counts as an activity event?*
Anthropic names three types: logins, admin actions and configuration changes.

*Does the Claude Platform appear in Compliance API data?*
It does for activity events, which cover Claude Enterprise and the Claude Platform alike. For chats, uploaded files and projects, the announcement names Claude Enterprise alone.